# Troubleshooting: "No complete <narration> block found" when Claude narrates a deck

**Setting.** A Python script built on the Anthropic SDK asks `claude-sonnet-5-5` to narrate a slide deck PDF, following the Claude Cookbook pattern. The prompt requests one `<narration>` block that holds `<page_narration id=1>`, `<page_narration id=2>` and so on, one per page. The script then extracts that block:

```python
import re

pattern = r"<narration>(.*?)</narration>"
match = re.search(pattern, completion.strip(), re.DOTALL)
if match:
    narration = match.group(1)
else:
    raise ValueError(
        f"No complete <narration> block found (stop_reason={narration_response.stop_reason!r}). "
        "If stop_reason is 'max_tokens', the response was truncated: raise max_tokens above."
    )
```

**Symptom.** The `ValueError` is raised because the pattern needs both the opening and the closing tag and did not find a complete pair.

**Diagnosis.** Read the `stop_reason` in the error text. The value `'max_tokens'` means that the response was cut off at the output budget. Narrations are long: the Cookbook's 27-page deck produces well over 20K output tokens, far more than the 8192 that its general helper function allows.

**Fix.** Raise `max_tokens`; the Cookbook uses 32000 for that deck. The Anthropic Python SDK requires streaming for requests this long, so make the call through `client.messages.stream` and keep the final message:

```python
with client.messages.stream(model=MODEL_NAME, max_tokens=32000, messages=messages) as stream:
    narration_response = stream.get_final_message()

completion = "".join(block.text for block in narration_response.content if block.type == "text")
```

`get_final_message()` returns the complete message, which supplies both the text blocks and the `stop_reason` used in the error. If `'max_tokens'` appears again, raise the budget further.

**Not a fault.** The call may take a few minutes to finish for a deck of this size.